**Giving a team or yourself preprint access in Claude**

On Team and Enterprise plans, adding preprint search for an organization is the Owner's task: in Admin settings > Connectors, the Owner clicks "Browse connectors", then "bioRxiv", and finishes with "Add to your team". A person connecting it as an individual Claude user opens Settings > Connectors instead, locates "bioRxiv" and clicks "Connect". Both paths set up Claude's bioRxiv connector, which reaches the bioRxiv and medRxiv servers.